**My chat loop saves only the text of each Claude reply. I've just enabled threshold compaction. Does that habit need to change?**

Yes: keep the whole response content. Threshold compaction (beta, header `compact-2026-01-12`) is the Messages API feature that automatically summarizes older context, and it returns the summary in a `compaction` block. To continue the conversation, append the response to your messages with that block included. In the Python SDK:

```python
messages.append({"role": "assistant", "content": response.content})
```

On the next request, the API automatically drops every content block that comes before the `compaction` block and picks the conversation up from the summary. Trimming the older turns is handled for you, provided the block is present in the messages you send back.